Two owners document the layers of a Swift app that runs Claude inside Apple's Foundation Models framework. For the requests that travel to Claude, the Claude API reference describes the underlying Messages API. For how to annotate a type for structured output, define an on-device tool, hold a session or read a conversation's entries, Apple's pages at https://developer.apple.com/documentation/foundationmodels apply. Those tasks use `@Generable`, `Tool`, `LanguageModelSession` and `Transcript` respectively, all of them framework names rather than types defined by the beta Claude for Foundation Models package.